A simulation, a solver run, or a job submitted to a batch or high-performance computing (HPC) system is long-running work, and in the Model Context Protocol (MCP) the foundation for such workflows is Tasks. How these jobs fit the tasks architecture, with its asynchronous execution, progress and cancellation mechanisms, is discussed in the MCP Scientific Computing Interest Group. For that reason the group's charter names the Tasks and Events WG (working group) as related.